**Creating beta messages on Bedrock and Vertex with anthropic-sdk-typescript**

Bedrock and Vertex users of Anthropic's TypeScript SDK received a method for creating messages under the `beta` namespace on 2024-10-22, written `beta.messages.create()`. On that date the SDK also took in a new model and a beta for computer use, identified as `computer-use-2024-10-22`. The release that carried these additions was version 0.30.0.